Tokens meant for some other service should not unlock the Claude API. The SPIFFE Workload API makes the caller name an audience each time it fetches a JWT-SVID, the signed token for a workload's identity, and Anthropic can check that value during Workload Identity Federation. Configure spiffe-helper or the Workload API call to request one value, `https://api.anthropic.com` in the examples, then require that same string on the federation rule. The rule field that enforces it is `audience`, and it should never be left out.